**Q: After moving from Claude Sonnet 4.6 to Claude Sonnet 5, my token counts jumped even though the prompts are identical. Is this a bug?**

No, the tokenizer changed. A tokenizer splits text into the tokens that get counted, and the new one in Claude Sonnet 5 produces about 30% more tokens for the same text than Claude Sonnet 4.6 does. Revisit any token estimates or limits you calibrated on the older model. The context window is 1M tokens and max output is 128K on both models, so the same text takes up more of that space on Claude Sonnet 5. For image inputs, Claude Sonnet 5 offers high-resolution vision (2576px).